**`tool_result` blocks and the unchanged `assistant` message**

`tool_result` is the content block that returns a client tool's output to Claude in the Messages API. It travels in a `user` message, and that message is the second of two additions to `messages`. The first is an `assistant` message containing the previous response's `content` exactly as it came back. Every `tool_use` block (Claude's request to run a tool) gets one `tool_result`, whose `tool_use_id` repeats the `id` of the call being answered.

```json
{
  "role": "user",
  "content": [
    {
      "type": "tool_result",
      "tool_use_id": "toolu_01A09q90qw90lq917835lq9",
      "content": "15 degrees"
    }
  ]
}
```